code-simplifier is the agent in Anthropic's PR Review Toolkit plugin (`pr-review-toolkit`) that focuses on code simplification and refactoring. The plugin's README recommends running it after code has passed review, to improve clarity and maintainability. For the period while a pull request is under review, the README gives broader advice: use any of the plugin's agents for specific concerns that are raised, and do a targeted re-review after fixes are made.